Dmitri wrote a careful file of company background for his agent, yet the agent's answers show no sign of it. His script lives at the top of the repository, while the file sits in a subfolder that his code never mentions.

For a Python Claude Agent SDK agent to pick up `CLAUDE.md`, its persistent memory and instructions file, the Claude Cookbook tutorial "The chief of staff agent" (September 12, 2025) does three things. It places the file in the working directory, as `chief_of_staff_agent/CLAUDE.md`. It points the `cwd` argument of `ClaudeAgentOptions` at that directory. It also passes `setting_sources=["project"]`.

```python
from claude_agent_sdk import ClaudeAgentOptions

options = ClaudeAgentOptions(
    model="claude-opus-5-5",
    cwd="chief_of_staff_agent",
    setting_sources=["project"],
)
```

Dmitri replaces `chief_of_staff_agent` with his own subfolder's name and passes these options to `ClaudeSDKClient`.